**Personal keys and service account keys**

Personal keys and service account keys are API key types that you create in the Claude Console, available since August 27, 2026. A personal key acts as you, and a service account key acts as a service account, each with that account's permissions. They stop working when you leave the organization or when the service account is archived. These keys let organization admins more easily track usage for each account and ensure key usage is legitimate. Workspace API keys remain supported as a legacy option.